**Q: People outside my industry always get our typical customer wrong. To see if an AI model shares that misconception, should I just ask whether it believes it?**

Leave the assumption unnamed. The default assumptions probe, part of the Outsider Test in Claude Academy's AI Capabilities and Limitations course, has you ask a question that would reveal whether the model defaults to the outsider's view without stating that view directly. In your case, ask the model to describe the typical customer in your field, then note what it treats as normal. Other assumptions worth probing include what a "standard" case looks like, and which tool people actually use versus the one that gets press. You are looking for inherited bias: a sense of "default" absorbed from training data.